**Making the Linear agent iterate against a rubric**

When the agent behind the Linear × Claude Managed Agents bridge should iterate on its work and be graded against a rubric, the change is in which event the bridge sends to the session. In place of `user.message`, it sends `user.define_outcome`, and that swap turns on the rubric-graded iterate loop. Of the six extensions named in the CLAUDE.md of the `managed-agents/linear` quickstart, this is the one called Outcomes.